Ten of sixteen proteins that reached the market or the clinic scored above 40, the textbook cut-off for the instability index, with the group as a whole spanning 11.5 to 65.1. A threshold that most of these proteins cross does not discriminate, so the number belongs in a design dossier only because reviewers request it and should not drive any decision. That finding and recommendation are recorded in `backtests.md`, the back-tests page for Anthropic's binder-gauntlet skill.